**Q: So I shouldn't run half a page over the limit, and I shouldn't stuff in extra material to look thorough either. Do I have that right?**

Yes on both counts, per the drafting reference for grant-rfp-writer, a skill in Anthropic's Small Business plugin. It says to respect the page limit exactly, because over-length responses get truncated or rejected. The limit constrains what to include, and deciding what to cut is part of the work.

It also says not to pad. Evaluators read many proposals in a sitting, and a tight response that answers the criteria is more pleasant to score. In the reference's words, "pleasantness at hour six of scoring is worth real points."